With memory on, people on the Free, Pro, Max, and Ultra plans can get a monthly recap of how they use Claude, either on the web or in Claude Desktop. These are the availability terms that the Claude changelog gave on July 9, 2026, when the feature was in beta. The recap they apply to is Reflect.